**Get a Dream on Google Cloud (Anthropic managed)**

Get a Dream retrieves a dream, an asynchronous job that reorganizes a memory store, by its ID. On Google Cloud (Anthropic managed), the URL on `claude.googleapis.com` contains the project, `locations/global` and the workspace ID, followed by `invoke/v1/dreams/$DREAM_ID`. The bearer token comes from gcloud's application-default credentials. The Dreams API is in research preview.

```bash
curl https://claude.googleapis.com/v1/projects/$ANTHROPIC_GOOGLE_CLOUD_PROJECT/locations/global/workspaces/$ANTHROPIC_GOOGLE_CLOUD_WORKSPACE_ID/invoke/v1/dreams/$DREAM_ID \
    -H 'anthropic-version: 2026-10-21' \
    -H 'anthropic-beta: dreaming-2026-04-21' \
    -H "Authorization: Bearer $(gcloud auth application-default print-access-token)"
```